Halfway through planning a Microsoft Foundry deployment, the developer of a furniture cut-list generator notices that there are two hosting options. The generator hands Claude Opus 4.5 a fixed token allowance to work out plywood layouts, and the draft plan says "hosted on Azure."

The plan needs a change. The allowance is extended thinking, the deprecated Messages API setting that pairs `thinking.type: "enabled"` with `budget_tokens`. Microsoft Foundry hosted on Azure lists a single model for it: Claude Haiku 4.5. Claude Opus 4.5 with extended thinking appears under Microsoft Foundry hosted on Anthropic, where its status is available.

That leaves two supported routes. The developer can pick the hosted-on-Anthropic option and keep Claude Opus 4.5, or stay with Azure hosting and use Claude Haiku 4.5. Hosted on Anthropic also lists Claude Opus 4.6 and Claude Sonnet 4.6, but as deprecated.